**`CLAUDE_CODE_MAX_TURNS` and project threads**

`CLAUDE_CODE_MAX_TURNS` is a variable that sets a cap on agentic turns. When a thread in a Claude Code project, the session Claude started for a task, reaches that cap, it shows "Reached the turn limit". Sending another message continues the thread. You can also raise the variable's value or remove it in the place where it's set. Projects are in public beta on Pro, Max, Ultra, Team, and Enterprise plans.